**The fleet view**

The fleet view is the part of the code-modernization plugin's live pane in Claude Code that tracks agents at work. It counts every agent loop that makes a tool call. That count includes a workflow's agents, which the engine does not list by name. The pane displays how many agents are active, how many are done, and what the most recent ones are doing.